"The AI Fluency Framework" is the third part of the Claude Academy course "AI Fluency for creative work". It has one lesson, titled "The 4D Framework". In the outline, this part comes after The Creative Lenses and before The Inner Loop and The Outer Loop, the two parts whose lessons cover Description and Discernment and then Delegation and Diligence.